Players on a chess-coaching site upload a finished game and want commentary that reads like a coach talking them through the middlegame. What they often receive is a string of fragments, one per move.

An XML format indicator suits this. It is a tag whose name describes the style you want, and you ask Claude to write inside it. For current Claude models, including Claude 4.6 and later and Claude Haiku 4.5, it is one of the particularly effective ways to steer response format. The developer adds this line to the prompt:

```text
Write the prose sections of your response in <smoothly_flowing_prose_paragraphs> tags.
```

The tag name states the format: smooth, connected paragraphs. Other effective methods include describing the desired output positively and matching the prompt's own style to the output wanted.